A consultant tries to tag every message she sends to clients so she can review them later, but she forgets about half the time. Her automation so far only looks at incoming mail.

Outgoing mail has its own event in the email-agent demo from Anthropic's claude-agent-sdk-demos repository. A listener (an event-driven TypeScript script) with the `email_sent` event is triggered when the user sends an email, and its handler receives the sent `Email` plus the `ListenerContext` of available actions. The demo's client tracker example checks the recipient, notifies, then applies a label:

```typescript
export const config: ListenerConfig = {
  id: "track_client_emails",
  name: "Track Client Communications",
  enabled: true,
  event: "email_sent"
};

export async function handler(email: Email, context: ListenerContext): Promise<void> {
  if (!email.to.includes("client")) return;

  await context.notify(`Sent to client: ${email.subject}`);
  await context.addLabel(email.messageId, "client-sent");
}
```

The filter reads `email.to`, so she replaces `"client"` with text from her clients' addresses.